Five seconds is the shortest pause and 120 seconds the longest that Anthropic leaves between tries at delivering a Claude Managed Agents webhook event. The pauses grow exponentially and are jittered. An endpoint gets three tries at most for a given event, and no further try follows when its response is one that causes auto-disable, meaning the endpoint is switched off automatically. Together these limits make up the webhook retry behavior, which is tracked per endpoint and per event.